`mcp dev` is the command that launches the MCP Inspector, the browser-based testing tool included in the Python MCP (Model Context Protocol) SDK. It takes the server's file name as its argument. Activate the project's Python environment before running it; the project's README gives the exact activation command. For a server saved as `mcp_server.py`:

```bash
mcp dev mcp_server.py
```